# Test plan for a client that drives async-tool sessions

These cases exercise a client for Claude Managed Agents (beta) sessions with async tools. A call "waits on you" when it needs your answer, such as an approval or a result.

**Case 1: a subagent's call needs you.** Expect the call on the primary thread's stream immediately. A result that the server writes for it shows up on the subagent's stream instead.

**Case 2: the error copy arrives first.** When you deny such a call or the server closes it, the primary stream also gets a copy of the error result, and the copy can precede the call's own event. Pass: the client does not start a call that already has a result. Repeat with the subagent's thread archived, where the copy might never come.

**Case 3: a late answer to a workflow run.** A run's thread follows the subagent rules and adds two. A stop other than the budget fails the thread, ends its scripts and closes its open calls, even those waiting on you. Acceptance of the thread's result also ends its scripts and closes their calls. Pass: the client tolerates a 400 when it sends a result for such a call after the thread is archived.

**Case 4: outcome timing.** Send `user.define_outcome` while the session is `running` and expect it to wait until the turn ends, as an outcome evaluation does. Send it at `requires_action` and expect a 400 error.

**Case 5: a script at the budget cap.** The script's first new call gets an error. One more call after that error makes the server end the script once its open calls have results. If scripts are paused over a lot of unread output, pass means that the client raises or removes the budget before any open call on that thread gets a result, including before answering a waiting call.